Hedge funds, systematic managers and market makers have a guide from Anthropic addressed to them on the subject of AI adoption. The same audience takes in digital-asset firms, private equity and private credit firms, venture capital firms, wealth managers, and financial advisors. Anthropic groups all of these readers under the heading of investment and trading firms, and the document written for them is titled "The AI investment firm".